**What kinds of jobs is Claude Code in Slack meant for?**

Anthropic named three uses when it announced Claude Code in Slack on December 8, 2025. The first is bug investigation and fixes: you ask Claude to look into and fix bugs as soon as they're reported. The second is quick code reviews and modifications, such as having Claude implement a small feature or refactor code based on team feedback. The third is collaborative debugging. When a team's discussion supplies crucial context, such as error reproductions or user reports, Claude can use that information to inform how it approaches the debugging.